**Web Search as a server-side tool in Claude Desktop on 3P**

Web Search in Claude Desktop on third-party (3P) is a server-side tool: the inference provider executes it, and the desktop app does not. Availability therefore follows the configured provider. It is available on Google Cloud's Agent Platform, Microsoft Foundry (on both hosting options), the Anthropic API, Claude Platform on AWS, and Claude Models on Google Cloud (Anthropic managed). This provider-native search uses the provider's own search backend. Claude Desktop needs no setting for it, and any setup that is required happens with the provider.